**If Claude writes a page for me, can the Folder plugin publish it so that people can leave notes, and can it be updated afterwards?**

Yes. The Folder plugin in the Claude Marketplace includes a skill called `folder-artifacts` for this. An artifact here is a page that Claude wrote and published to Folder. The skill's description covers four steps: publishing the page to Folder as an artifact, sharing it, reading the notes that people leave on it, and changing it with a new version. According to the listing, the skill is meant for moments when the person asks to publish, keep or share a page that Claude made.